A support lead forwards complaints that the checkout feels sluggish today, and the developer on call needs to know which calls are dragging right now. She already has Claude Code open and her project is onboarded to Firetiger.

The Firetiger plugin's query command answers questions like this:

```
/firetiger:query
```

It queries traces, logs and metrics with SQL. A request can be phrased like "show me the slowest API calls in the last hour," which is exactly what she needs to see. Because the plugin connects to Firetiger's MCP-powered platform from inside Claude Code, she gets at the telemetry without leaving her editor. If the results point to a latency regression, the plugin's `/firetiger:investigate` command is there to track it down systematically.